A script that writes an RBAC Group's Claude Code managed settings through the Claude API can safely send the request again in one case where the outcome is uncertain: the write may or may not have taken effect. In the Claude Code Managed Settings API, a beta for Claude Enterprise organizations, that case is a write answered with HTTP status `503`, and a retry of it does no harm even if the first attempt applied.